**Missing, different, or misplaced toolset labels**

Three labeling mistakes get a browsing request rejected by the Claude API with `invalid_request_error`: omitting the label from a browser member's result, giving it another value, and putting it on the result of a non-member call, such as a call to your own tool. The label is the `toolset_name` field of the browser use tool (`browser_toolset_20260801`). Member results, and only those, carry this line:

```json
"toolset_name": "browser"
```